**Starting a custom skill from a working example**

Rather than designing a skill folder from nothing, you can borrow the shape of one that already works. The folder layout and the `SKILL.md` frontmatter are the parts worth keeping, while the instructions should be swapped out for ones describing your own task for Claude. Skills suitable for reading and copying this way are published on GitHub in Anthropic's skills repository, github.com/anthropics/skills.